**How logging output reaches you in the Anthropic TypeScript SDK**

Unless told otherwise, the Anthropic TypeScript SDK (`@anthropic-ai/sdk`) writes its log messages to `globalThis.console`. An application that already has a logging library can hand an instance to the client through the `logger` option. Most libraries work, among them pino, winston, bunyan, consola, signale and @std/log. A logger that fails to work is worth reporting as an issue.

Two filters stand between an SDK message and your screen once a custom logger is in place. The first is the client's `logLevel` option, which decides what the SDK passes along at all. The second is the level configured on the logger, which can discard messages that the SDK did pass along. A debug message is visible only if both filters admit it. Pino illustrates the point: it starts at level "info", which hides debug messages, so it has to be created at "debug" as well.

```typescript
import pino from "pino";

const logger = pino({ level: "debug" });

const client = new Anthropic({
  logger: logger.child({ name: "Anthropic" }),
  logLevel: "debug"
});
```

The choice of logger also determines how much detail each entry carries. Certain loggers, pino being one, print the message text and nothing more, so HTTP headers and bodies are absent from their output. The default console logger does print headers and bodies. On Node.js and Bun, however, nested values are shortened, which is why a request's `messages` field appears as `[Array]` instead of its contents.